Claude Code Action's pull request process, set out in the CONTRIBUTING.md of anthropics/claude-code-action, has six steps. The contributor creates a new branch from `main`, makes and commits changes, runs the tests, type check and format check, pushes the branch and opens a pull request, ensures all CI checks pass, and requests review from maintainers.

```bash
git checkout -b feature/your-feature-name
git add .
git commit -m "feat: add new feature"
bun test
bun run typecheck
bun run format:check
git push origin feature/your-feature-name
```